**All I see on our self-hosted Claude Managed Agents console is a Continue with SSO button. Isn't the server API key supposed to work as a login too?**

No, the console on a self-hosted Claude Managed Agents server doesn't accept the server API key. You click **Continue with SSO** and sign in through your identity provider, which is how people get into the console.

You might instead get a message saying that logging in isn't set up on this server. That isn't something you fix from your browser or by finding a different key. It means that an administrator still has to complete the sign-in setup, which is done once for the server.